**Worked example: a hiring budget in Claude Sheets**

Suppose a manager needs a hiring budget that several colleagues will edit. Anthropic has said that working with Claude on a project often meant moving the output to another tool, where Claude had no live access to follow progress and changes. Claude Sheets, a spreadsheet in beta that Claude builds and edits with the user, lets the budget stay in Claude instead.

**Creating the sheet.** The manager asks Claude for a hiring budget. Claude can generate spreadsheets with tabs, formulas, formatting, and drop-downs, often from just a prompt like this one. A request for a campaign tracker is another prompt of the same kind.

**Revising it.** When the manager asks for changes, Claude makes them in the cells. Each new edit is outlined, so the manager can track what changed.

**Working as a team.** The manager shares the sheet, and the team and Claude work on it together.

**Reaching a limit.** At its launch on November 10, 2026, Claude Sheets offered only simple spreadsheet functionality, and Anthropic said it was working on adding more. If the budget comes to need the full functionality of Excel, the manager can export the file to .xlsx or CSV, or use Claude for Excel.

**Handing it off.** Anthropic's approach is that sheets, like documents, boards, and dashboards, stay in Claude for shared editing and move directly into partner tools when they are ready. For the hiring budget, the manager could continue in partner tools including Airtable, Asana, monday.com, and Smartsheet.